**Q: When I type into the Bubble AI Agent, what does Claude actually get? Just my message?**

A: It gets considerably more. The Bubble AI Agent is a chat window inside the editor of Bubble, the no-code app platform, where you can ask how Bubble works or request a feature for your app. On the backend, Bubble enriches each message with context about your app: its elements, its data schemas (how its data is structured) and its logic. Claude also receives extensive instructions about Bubble's visual development language, along with a set of Bubble-specific tools for modifying apps. Bubble's Claude case study describes this setup.